`thiserror::Error` is derived by an enum that represents a separate family of failures in the Anthropic SDK for Rust. The alternative shape is an opaque `…Error` type with a `kind()` method. Either one converts into the crate's `Error`, as `Other` unless a variant fits. An error message may include its cause. In that case `source()` skips what the message repeats, by way of `error::source_after`, and `Error::downcast_ref` still finds it.